**Deposit date vs. transaction date for PayPal**

The deposit date is the date that the month-end-prep skill in Anthropic's Small Business plugin uses when it reconciles PayPal records against QuickBooks bank entries. The skill's settlements reference rules out the transaction date for this purpose because PayPal batches its payouts. Its example is a sale made on April 28 that may not deposit until May 2.